**Finding and summarizing Lucid documents inside Claude**

To search for an existing Lucid document, pull it up, share it or get a summary of it, a user can stay inside Claude. These four abilities come on top of diagram creation, so Claude can handle both new diagrams and documents made earlier. The integration providing them is the Lucid connector, available through the Claude marketplace.